**Q: I'm scripting onboarding for our team. How do I put a user into one of our Workspaces through the Claude API?**

Use the Create Workspace Member endpoint of the Claude API. It adds a user to a Workspace as a member, and you call it with an HTTP `POST`:

```
POST /v1/organizations/workspaces/{workspace_id}/members
```

Replace `{workspace_id}` with the ID of the Workspace that the person should join. The JSON body names the user with `user_id` and gives the role with `workspace_role`. On `https://api.anthropic.com`, the full URL is `https://api.anthropic.com/v1/organizations/workspaces/{workspace_id}/members`. A successful call returns a `WorkspaceMember` object, the record that ties the user, the Workspace and the role together.